Six separate handlers update the screen in a craft brewery's batch-log chat, and replies and tool activity sometimes land in the wrong order. The developer wants one place where agent activity becomes interface state. The assistant-ui quickstart for Claude Managed Agents (beta) shows that structure. A managed session, the running agent instance, produces events, the messages exchanged between application and agent such as user turns, tool results and status updates. The quickstart uses a single reducer to turn that session event log into chat messages and tool cards, and it builds the chat from assistant-ui primitives. The app is a runnable spreadsheet analyst, close to the brewery's use, found at `managed-agents/assistant-ui` in the `anthropics/claude-quickstarts` GitHub repository. The developer can model a replacement for the six handlers on its reducer.